Meeting every stated requirement does not guarantee a response from the Compliance API's Security posture results endpoint. Some organizations get 404 with the Security posture page not turned off and all three conditions satisfied. Those conditions are a Claude Enterprise plan, Security posture being available to the organization, and a parent organization with the Compliance API enabled. Besides them, the caller needs a Compliance Access Key whose scope matches the data being read, either attestation activities in the Activity Feed or current results.